**Q: I cover a bunch of positions, not one. How is Claude told to handle that in thesis-tracker, and what about picking things up again in a later session?**

The thesis-tracker skill in Anthropic's anthropics/financial-services repository addresses both points in its notes. If the user manages multiple positions, Claude is told to offer a full portfolio thesis review. The instruction is to offer it, which leaves the choice with you. The phrase "review my positions" is also among the skill's listed triggers.

For continuity, the skill tells Claude to "Store thesis data in a structured format so it can be referenced across sessions". It does not name a particular file type or storage system. The requirement is that the data be structured and available for reference later.